**Telling Voyage AI which text is searched and which is searching**

Semantic search involves two kinds of text: the stored passages being searched and the question used to search them. When creating Voyage AI embeddings for this purpose, label each kind differently. Stored passages get the value `"document"`, while the search question gets `"query"`. The parameter that carries the label is `input_type`. In Python with `voyage-4`, the question side looks like this:

```python
import voyageai

vo = voyageai.Client()
query = "When is Apple's conference call scheduled?"
query_embd = vo.embed([query], model="voyage-4", input_type="query").embeddings[0]
```

The matching call for the corpus passes `input_type="document"`.